Customers of a label-printing shop upload artwork, and Claude later locates the barcode. The upload form should say right away whether a file would be shrunk, without running the model to find out.

The Claude API's Token counting endpoint can answer this, because it honors the `transformations` field. Send it the artwork as an embedded image block:

```json
{
  "type": "image",
  "source": { "type": "base64", "media_type": "image/png", "data": "..." },
  "transformations": { "oversized_image": "error" }
}
```

If the image would be resized, counting rejects it exactly as the Messages API would, before any inference.

Two cautions apply. Counting rejects images supplied by URL or file ID without fetching them, so those are checked only at Messages time. And a successful count doesn't show that the image meets the Messages API's request limits.